A sailing school runs its seamanship Q&A assistant on three platforms: the Claude API, Vertex AI, and Amazon Bedrock. The developer passes retrieved handbook passages to Claude so that answers carry citations, and she wants to know whether an opt-in header is still needed.

The feature is search result content blocks, which enable natural citations with source attribution in retrieval-augmented generation (RAG) applications. They launched in beta on July 3, 2025, and enabling them then required this beta header:

```
search-results-2025-06-09
```

On August 8, 2025, search result content blocks came out of beta on the Claude API and Vertex AI, and the header was no longer required. That announcement named only those two platforms. Amazon Bedrock followed on November 21, 2025, when search result content blocks became available there with no beta header required. She can drop the header from the assistant's requests.